One number for a whole group of claude.ai projects is a reasonable request, and so is charging each project's Claude spend back to a client-matter number, a cost center or some other internal code. Both come down to marking projects with a code and letting reports add up usage and cost by that code. Claude Enterprise organizations do this with project tags, a beta feature in which each tag is a label such as `cost_code` set to `CC-4410`.